**Content blocked although it has no listed label**

A file or email can be refused by the local Microsoft 365 connector in Claude Desktop even though none of the blocked Microsoft Purview labels is on it. With a label list set, the connector blocks any item it checks whose label it can't read, such as a password-encrypted file. The specific cause is given by the `code` value in the connector's log, on the `mail_blocked_by_sensitivity_label` line for email or the `read_blocked_by_sensitivity_label` line for files.